A QA lead at a logistics company wants her AI agent to look through the team's free-form testing sessions, open one, and make changes, all from the editor. She already uses TestDino for test data.

The testdino-sessions skill fits this need. It belongs to the TestDino plugin in the anthropics/claude-plugins-community GitHub repository, and it is meant for requests to browse, inspect, create or update exploratory testing sessions in TestDino. It covers four tools:

- `list_sessions` finds sessions.
- `get_session` shows one session in detail.
- `create_session` makes a session.
- `update_session` changes a session.

Her three wishes map onto `list_sessions`, `get_session` and `update_session`. If she later needs a new session, `create_session` is covered by the same skill.